**I mostly chat with Claude in Japanese. Are the AI Fluency Index results just about English speakers?**

They cover more than English. Anthropic's AI Fluency Index, published in February 2026, compared rates of its 11 observable AI fluency behaviors across six languages: English, French, Spanish, Chinese, Japanese, and German. The rates were consistent, with most behaviors varying by 3 percentage points or fewer between language groups. Claude Haiku 3.5 performed the language detection, while Claude Sonnet 4 classified the behaviors. The sample still has limits: it consists of multi-turn Claude.ai conversations from January 20–26, 2026, and those users likely skew towards early adopters.